Before recommending an add-on to his colleagues, an IT coordinator wants a plain inventory: where does it run, and what parts come with it? The add-on in question is the Glean plugin for Claude, which is used to search company knowledge.

The plugin's marketplace listing on claude.com answers both questions. The Glean plugin runs on the user's computer. It includes six skills: catch-up, code-owners, codebase-context, find-examples, find-expert and glean_run. Alongside these come six agents, such as doc-reader and people-finder, and two hooks, PreToolUse and SessionStart, which run before a tool call and when a session starts. His inventory therefore has fourteen components in three groups, packaged in a plugin that runs on each user's own computer.